**Q: Hook is listed in `/hooks`, never runs, no error. Claude Code bug?**

More likely it's the matcher. When a Claude Code hook shows up in `/hooks` but doesn't fire, the usual culprit is its `matcher` field, the string that names the tools the hook applies to. Check the spelling first: a misspelled tool name gives you a matcher that matches nothing, and the hook fails silently, which fits the lack of an error. Matching is also case-sensitive and tool names are capitalized, so `"bash"` won't match while `Bash` will. Compare your value with real tool names such as `Bash`, `Edit`, `Write`, and `Read`.